# Migration memo: moving an agent off the `coordinator` type

**To:** owners of the Go, Java, Rust, PHP, Python, TypeScript, Ruby and C# provisioning scripts
**About:** agents on Claude Managed Agents (beta, `managed-agents-2026-04-01`)

Some of our agents still store a `multiagent` block, the field that lets an agent hand work to other agents, with the `coordinator` type. Each owner should either convert the block or drop it.

**Converting.** The first `multiagent_20261001` update you send lands on a stored `coordinator` block, so it is a full replacement. The API merges nothing whenever `coordinator` is the type of the stored block or of the update, and every setting the update omits takes its default. Send the complete configuration in that request. Later updates can be partial: once both sides are `multiagent_20261001`, omitted settings keep their stored values.

**Dropping.** An agent that no longer delegates can have the block cleared with `"multiagent": null`.

Four of the SDKs take their language's plain null value. Python passes `multiagent=None`, Ruby passes `multiagent: nil`, TypeScript passes `multiagent: null`, and C# assigns `Multiagent = null`.

The other four need a specific construct:

- Java calls `.multiagent(Optional.empty())`.
- Rust calls `.multiagent(Nullable::Null)`.
- Go sets `Multiagent: param.NullStruct[anthropic.BetaManagedAgentsMultiagentParamsUnion]()`.
- PHP sends the null through request options, as `requestOptions: ['extraBodyParams' => ['multiagent' => null]]`.

A script that simply skips the `multiagent` field leaves the `coordinator` block in place, since an update preserves the fields it omits.